**Reviewing a batch of speed edits without guessing**

A reviewer who receives prefetching, a timeout and a trimmed prompt in one patch cannot say which of them shortened the wait in a Claude API application. Splitting the work gives three diffs whose effects can be told apart. The reviewer also needs to know how far each edit was tested. An edit with both a timing and a check on the project's quality eval carries the tag *measured*. One with a timing at most carries *quality not checked*, and the remaining tag is *proposed*.